An evaluation set is the most important part of deciding whether to upgrade or change Claude models. It is built as benchmark tests specific to the use case. The candidate models are then tested with the application's actual prompts and data, and their performance is compared on accuracy of responses, response quality, and handling of edge cases. The final step is weighing the tradeoffs between performance and cost.